A union safety representative hears that a company has sped up its inspections with AI and immediately asks whether corners were cut. His concern is the people working on site, and he wants to know what happened to quality.

Anthropic's case study of AES, a global energy company using Claude on Google Cloud for safety audits, says the increased speed has not compromised quality. AES has seen a 10-20% improvement in audit accuracy. Dr. Marwan Sherri, Data Scientist at AES, attributed this to how the Claude-powered agents work: "These agents can't make mistakes due to their focus on details." That statement is Sherri's own view, while the reported improvement is the 10-20% range. The case study ties this accuracy to safety, a core value at AES, and to reliable protection for its employees and assets.